`reference_id` is a key nested inside the `external_user_details` object when the Python SDK creates a Claude API user profile, the record used to attribute requests to an end customer. It isn't a top-level argument of `client.user_profiles.create`. The arguments `name` and `access_type` do sit at the top level, beside `external_user_details` itself. In the example, `"cust-123"` is the nested value, and `"passthrough"` denotes a customer that buys API access from you.

```python
profile = client.user_profiles.create(
    name="Example Corp",
    access_type="passthrough",
    external_user_details={"reference_id": "cust-123"},
)
```